`healthy` and `last_checked_at` are fields of the Admin API `status` object for an Amazon S3 customer-owned storage bucket, your own bucket used with Enterprise Frontier Safeguards (beta). They are present when `status.type` is `available`, `active`, or `draining`. `healthy` says whether the bucket passed its latest check, and `last_checked_at` says when that check ran. For `available` and `active` buckets, a `healthy` value of `false` appears in the Claude Console as **Failed last check**.